An onboarding specialist at a SOC-playbook builder schedules kickoff calls a week ahead. The scheduling integration drops an Anthropic URL into each calendar invite so the customer can connect their organization during the call, yet by then the URL is dead.

That URL is a Claude Platform enrollment link, which takes an end customer to the Verification Portal to link their user profile. It works until the `expires_at` time in the response, about an hour after creation. A link made in advance and read later, in an invite or an email, can easily miss that window.

The better design puts a button in the product and points the invite to it. When the customer clicks during the call, the backend creates the link at that moment and shows it. If they close the tab, they can reopen the same link until it expires.